An esports league's match-recap generator has a small platform team that wants a chat alert whenever someone alters the organization's setup on Claude Platform on AWS. Their hand-kept list of "important" calls keeps missing things, most recently an archived workspace.

AWS CloudTrail groups these operations for them. It labels each Claude Platform on AWS IAM action as a Data event (high-volume, data-plane) or a Management event (control-plane). Five groups of actions are organization-scoped control-plane operations and are classified as Management events:

- workspace actions, such as `ArchiveWorkspace`
- external key actions, such as `RegisterKey`
- telemetry destination actions, such as `UpdateAccountTelemetryDestination`
- compliance actions, such as `ListComplianceActivities`
- rate limit increase request actions, such as `CreateAccountRateLimitIncreaseRequest`

Building the alert on Management events covers all five. Vault and webhook actions are also Management events, so the team will see those too.